Seven jurisdictions, namely Japan, Singapore, South Korea, Hong Kong, Taiwan, the United Kingdom and the United States, have government and parliamentary open data gathered behind a single interface that can be queried. Someone looking for legislation, court rulings, parliamentary records or procurement data across those places can find that interface in the Claude marketplace on claude.com, where it is listed as Twinkle Hub.